**Monthly API credits on Max and Ultra**

Monthly API credits are included with the Claude Max and Ultra plans, but they come with a restriction. They can't be used in Claude Code, the terminal and IDE coding tool, or in the Claude apps. That exclusion extends to usage credits, the feature that lets a subscriber keep using Claude after reaching plan limits: monthly API credits can't be put toward them.